**Early client features of the Anthropic Python SDK**

The client of the Anthropic Python SDK (anthropic-sdk-python) picked up three housekeeping features during 2023. Version 0.3.7 (2023-07-29) added client close handlers. Version 0.3.8 (2023-08-01) made constants available on client instances as well. Version 0.4.0 (2023-10-13) added a logging setup. Each one was the only feature listed for its release.